**Reference table: safety reporting deadlines in Anthropic's clinical trial protocol skill**

The clinical trial protocol skill in Anthropic's life-sciences repository gives Claude these timeframes for serious adverse events (SAEs) and for events of special interest, which are intervention-specific events needing special monitoring.

| Event | Recipient | Timeframe |
|---|---|---|
| SAE, first notice from the site | Sponsor's safety contact, by phone or email | Within 24 hours of learning that the event meets SAE criteria |
| Complete SAE report form | Sponsor | Within 24-48 hours |
| Unexpected related SAE | IRB, by portal or email | Per IRB requirements, typically 5-10 calendar days |
| Fatal or life-threatening unexpected related SAE | FDA | 7 calendar days (initial), 15 days (follow-up) |
| Other unexpected related SAE | FDA | 15 calendar days |
| Event of special interest | Sponsor | Within 24 hours |
| Device malfunction | Sponsor and manufacturer | Immediately |

The site's first notice may be preliminary. Updates follow as information arrives, and a final report is filed when the SAE resolves or stabilizes.

Besides unexpected related SAEs, the IRB receives reports of deaths and of protocol deviations involving increased risk. Its annual continuing review includes a summary of all SAEs.

FDA reporting belongs to the sponsor, which files IND Safety Reports for drugs (21 CFR 312.32) or IDE reports for devices (21 CFR 812.150) and summarizes SAEs in the IND/IDE annual report. A Suspected Unexpected Serious Adverse Reaction (SUSAR) is serious, unexpected and related. The sponsor gives it expedited FDA reporting, and investigators at every site are notified.

Events of special interest are managed by protocol-specific algorithms. A malfunctioning device may have to be returned for analysis.